**Case study: a statistics tutor that must catch its own errors**

An online course runs a chat tutor and is moving it to Claude Fable 5.2. Students ask a question, then follow up, and the course wants the tutor to say so whenever an earlier explanation was wrong. It also wants short questions handled with less thinking. Two pieces of the old system prompt bear on these goals.

The first piece is a pair of sentences borrowed from the Prompting Claude Opus 5.5 guide, which offers them for chat system prompts. They tell the model to treat an earlier answer as done and to put its thinking into the newest message. Anthropic tried them on Claude Fable 5.2 at `high` effort. Thinking on follow-up questions went down, and the model became far less inclined to point out mistakes in what it had answered before. A tutor that should keep re-examining its answers is exactly the setting where these sentences are left out, so the course removes them. A product without that requirement could still use them, after testing whether Claude Fable 5.2 continues to call out its own errors.

The second piece is a single line:

```text
answer directly without deliberating
```

Claude Fable 5.1 usually obeyed it. Claude Fable 5.2 goes on thinking at `medium` effort and higher even with the line in place, so it is deleted too.

What remains is the effort level, which governs how much Claude Fable 5.2 thinks and defaults to `high` on the Claude API. Lowering it is the way to reduce thinking on this model. The course tests lower levels against its own set of student questions before choosing one.